`jar tf` and `javap` are the two command-line tools for finding names inside the Anthropic Java SDK, the Java library for the Claude API. Running `jar tf` on the `anthropic-java-core` jar lists its entries, and piping that list through `grep -i` narrows it to a search term. `javap` takes the jar as its classpath, plus a class name under `com.anthropic.models`. Either command finishes quickly enough to use for locating a class or a builder method.

```
jar tf <anthropic-java-core jar> | grep -i <term>
javap -classpath <jar> com.anthropic.models....
```